Once a custom tool is defined and wrapped in an in-process MCP server, two steps remain before a Claude Agent SDK `query` uses it. First, hand the server to `query` so Claude has access to the tool. Second, pre-approve the tool's calls by listing its fully qualified name. In Python these steps use `mcp_servers` and `allowed_tools`, and in TypeScript they use `mcpServers` and `allowedTools`. Below, `weather_server` is a Python server that contains `get_temperature`:

```python
from claude_agent_sdk import ClaudeAgentOptions

options = ClaudeAgentOptions(
    mcp_servers={"weather": weather_server},
    allowed_tools=["mcp__weather__get_temperature"],
)
```